AfterShip Post-Purchase, the Claude marketplace plugin for AfterShip shipments and returns, includes these tools for handling returns:

- `list_returns`
- `get_return`
- `approve_return`
- `reject_return`
- `receive_return_items`
- `resolve_return`
- `add_return_comment`

It also has two return workflow tools, `get_return_workflow` and `list_return_workflow`. Per its listing, Claude moves returns through approval, receiving, and resolution with the user's confirmation.